To supply runtime context to Zoom Virtual Agent inside an Android app, the app injects it through `window.zoomCampaignSdkConfig`, with the campaign URL hosted in an Android WebView. Hosting the URL and injecting the context are the first two items of the integration model laid out by the partner-built Zoom plugin for Claude, in its skill called `virtual-agent/android`.